Before changing how a configuration parser behaves, Diego needs to see every place that calls it. The calls are scattered through several Go services, and he would rather describe what he wants in a sentence than compose a query.

The Sourcegraph plugin for Claude Code has a slash command for this:

```
/sourcegraph:sg-search
```

The command runs a Sourcegraph search and accepts either natural language or keyword syntax. The plugin's own example of a query fits Diego's case: "find all callers of parseConfig across our Go services". A colleague who prefers keyword syntax can use the same `/sourcegraph:sg-search` command with that style instead. The search goes to the user's Sourcegraph instance via MCP, so Diego sets the environment variables `SOURCEGRAPH_ENDPOINT` and `SOURCEGRAPH_ACCESS_TOKEN` first.